**One-page brief for a budget owner: committing to Claude Haiku 5.5**

You asked what the engineering group is signing up for by building the parts-catalog extractor on Claude Haiku 5.5. Four points bear on the approval.

**How long it will be there.** The model is marked Active (latest). Its release date was October 7, 2026, and Anthropic commits not to retire it before October 7, 2027. A project plan can count on that window and should treat the end date as a floor.

**Where it can be bought.** Seven platforms carry it:

1. Claude API
2. Amazon Bedrock
3. Amazon Bedrock (bedrock-runtime)
4. Claude Platform on AWS
5. Microsoft Foundry
6. Claude Models on Google Cloud (Google managed)
7. Claude Models on Google Cloud (Anthropic managed)

Google Cloud appears twice because there is a Google managed version and an Anthropic managed version.

**What Anthropic has said about its safety.** The Claude Haiku 5.5 system card sets out the safety evaluations and the deployment decisions for the model. It is the document to read for that question.

**How engineering will track its limits.** Today's figures are a 1M token context window and 128K output tokens on the synchronous Messages API, with text and images as input and text as output. The extractor will not rely on a copied spreadsheet of these numbers, because the Models API lets software query the model's limits and capabilities directly.

**Price.** Prompts up to 100,000 tokens cost $0.10 per million input tokens and $0.50 per million output tokens. Prompts over 100,000 tokens cost $0.50 and $2.50. Catalog pages fall well inside the lower tier.